Context management on the server side of Claude Platform, together with server-side compaction, supplies the conversation shapes that the preserved-thinking check honours. That check validates replayed `thinking` blocks on models such as Claude Haiku 5.5 by comparing the conversation as the client sent it, so the API's own threshold compaction and context editing never register as edits. On-demand compaction is among the honoured shapes too; it is a beta, `compact-2026-09-04`.